# How to work with several tabs in the Claude `browser` toolset

The `browser` toolset in the Claude platform's beta Messages API has four actions for managing tabs. The steps below use them in a typical order.

1. **See what is open.** `list_tabs` lists all open tabs and gives the tab_id, title and URL of each.
2. **Open another tab.** `new_tab` opens a new empty tab and returns its tab_id.
3. **Choose where actions go.** `switch_tab` requires a `tab_id` string and makes that tab the active tab, which is the tab that actions without a `tab_id` apply to. Its input has a single field, shown here with an illustrative value:

   ```json
   { "tab_id": "tab-2" }
   ```

4. **Or name a tab on one action.** Actions such as `scroll`, `scroll_to` and `get_page_text` have an optional `tab_id` field for the tab to act on. Leaving it out sends the action to the active tab.
5. **Close a tab.** `close_tab` closes the tab with the given tab_id.

To confirm which tab is active after a call, look at the `tabs` inventory of a `browser_state` block. Each open tab appears there as a `BetaBrowserStateTabEntry`. The entry's `tab_id` is the caller-assigned identifier for the tab, and `title` and `url` describe the page that the tab is currently showing. Those two strings may be empty, and a blank tab legitimately has both empty. The `active` field marks the tab that is active after the call. As long as `tabs` is non-empty, exactly one entry has that mark.